**Signs that a Claude Code project needs a configured environment**

A build might depend on a host that is missing from the default allowlist of domains. It might expect a variable such as `NODE_ENV` to be present, or require packages that have to be in place before Claude begins. Any of these needs goes beyond what **Default** offers to Claude Code cloud sessions, and the answer is to configure a cloud environment.